Choosing a model for a new agent in Claude Managed Agents comes down to how demanding the job is. Only the hardest long-horizon work calls for Claude Fable 5.2, which is written `claude-fable-5-2` in the agent config. A job that does not fall into that category takes the recommended default. For an ordinary agent, then, the model to put in the config is `claude-opus-5-6`.